A recipe blogger zips up her formatting workflow, uploads it to Claude, and gets an error. She re-zips the same folder three times with the same result. She is uploading a custom skill, a folder packaged as a ZIP file, and failed skill uploads have four common causes:

- The ZIP file exceeds size limits.
- The skill folder's name doesn't match the skill's name.
- The required `skill.md` file is missing.
- The skill name or description contains invalid characters.

Compressing identical contents again leaves those problems in place, so she checks each in turn. If she renamed the skill but left the old folder name, for instance, she makes the two match, packages the folder again, and uploads the new ZIP.